**Who decides which models show up for Claude Tag in our Slack?**

*Q: Is it Anthropic or my company that picks the models I can use with Claude Tag in Slack? A friend at another company seems to have different options.*

Both have a part in it. Anthropic manages the overall list of models on offer for Claude Tag, the Claude app that replies when you mention `@Claude` in Slack. Your organization's settings then narrow that list to the models its members can use. Two companies with different settings can therefore end up with different choices, which would explain what your friend sees.

Model choice is part of Claude Tag, which is available on Team and Enterprise plans. It isn't available on individual plans (Free, Pro, Max, or Ultra) or for third-party deployments.